**`sandbox.autoAllowBashIfSandboxed` set to `true`: zero prompts?**

*Claude Desktop, Code sessions. If I turn this on, are shell approvals gone for good?*

Most of them, not all. With Claude Code's `sandbox.autoAllowBashIfSandboxed` set to `true`, most sandboxed shell commands in a Claude Desktop Code session run without asking you, so expect that some can still prompt. The setting is off unless someone turns it on.

It concerns commands that run inside the sandbox, the network and filesystem limits on shell commands. Those limits apply on macOS. On Linux devices and Linux SSH hosts, they need the `bubblewrap` and `socat` packages, and on Windows devices Claude Code doesn't sandbox shell commands. If you plan to set the key in Claude Code managed settings, first check how those settings interact with Claude Desktop's policy, because they can replace its sandbox.